"Engineers, agents, and Black Friday: what Shopify learned at peak" is a Shopify webinar listed on claude.com for December 3, 2026, and two of its stated topics concern how far to rely on AI. The first is how to test an AI tool against your team's past decisions before you trust it with new ones. The second is where agents earned their place in peak preparation, and where a person still has to make the call.